An `*anthropic.Error` value carries the details of a request that the Claude API answered with a non-success status code. The Anthropic Go SDK fills it with the `StatusCode`, the `*http.Request` and the `*http.Response`, plus the JSON of the error body, much like other response objects in the SDK. It also holds `RequestID`, taken from the response headers, which is useful when troubleshooting with Anthropic support. Errors that don't come from the API use other types.

```go
// err was returned by client.Messages.New()
var apierr *anthropic.Error
if errors.As(err, &apierr) {
	fmt.Println(apierr.StatusCode, apierr.RequestID)
}
```